Schedule C and Schedule K-1 both feed an owner's personal 1040, but they serve different business types. Sole proprietors and single-member LLCs use Schedule C and owe self-employment (SE) tax. Partnerships and multi-member LLCs use Schedule K-1 and owe SE tax on earned income. That is how the two cases are set out in the business-types table of the tax-season-organizer skill, part of Anthropic's Small Business plugin.